The `anthropic_service_account` resource in the Anthropic Terraform provider (public beta) supports import through the `terraform import` command. An existing service account, a named non-human identity in the caller's organization, is imported by its ID, which replaces the placeholder `<service_account_id>`:

```shell
terraform import anthropic_service_account.example_service_account '<service_account_id>'
```

In this example from the provider's documentation, `example_service_account` is the sample label of the resource block.